Going from an idea to a finished Claude Code slash command can follow five ordered stages: design, file creation, frontmatter, testing and refinement. In this order the file exists with a basic prompt before any frontmatter is added, and refinement comes after testing. The sequence is the Development Workflow in the README of the command-development skill, which belongs to the plugin-dev toolkit in anthropics/claude-plugins-official.